**Q: Why does Claude for Manufacturing limit a blanket yes? It feels like bureaucracy.**

The plugin's `approval-gates.md` calls the reason practical, not procedural. A blanket yes is a broad approval such as "assume the same for everything else," and the trouble is that the word "fix" covers very different actions. The file's example pairs "restore the leading zeros" with "pick one of two duplicate work orders." Both are called fixes, and only one of them is safe. Someone who approves fixes in general cannot have judged the ones they never saw, so a yes reaches only what the person could see when they said it.